**What should I attach when I ask Anthropic for help with a failed EFS stack?**

Before escalating a CloudFormation failure for Enterprise Frontier Safeguards (EFS, in beta) customer-owned storage, try to find the cause. Unless the error is the immediate `Fn::Select` one, which signals a stack name and `RoleDigest` mismatch, you have two places to look. The **Create in AWS** step of the **Connect storage** dialog shows two read-only commands below the deploy command, and the AWS CloudFormation console has an **Events** tab for the stack.

If the reason is still unclear, send all of the output to your Anthropic account team. Don't rerun anything with `--debug` to make the report richer: debug output can include your AWS session token.